A data analyst runs a confined script on her Mac, and it fails partway through. She would like to watch, as it happens, what the script tried to do and why it was refused.

On macOS, Anthropic Sandbox Runtime (srt) taps into the system sandbox violation log store. This gives real-time notifications with detailed information about what was attempted and why it was blocked. Claude Code uses the same mechanism for violation detection.

srt uses `sandbox-exec` as its native sandboxing primitive on macOS, and that is the process name the log command filters on. To view violations live, she runs this and then repeats her script:

```bash
log stream --predicate 'process == "sandbox-exec"' --style syslog
```